**Risk register: depending on a Claude beta across platforms**

Beta headers let an application try experimental features and new model capabilities ahead of their arrival in the standard Claude API. This register lists what can go wrong for a product that relies on a beta and runs on several platforms, with our response to each risk.

**Risk 1: the feature changes.** Betas may have breaking changes, which come with notice. *Response:* keep beta-dependent code in one module so a change touches few files.

**Risk 2: the feature goes away.** A beta may be deprecated or removed. *Response:* keep a path that works without it.

**Risk 3: capacity and cost assumptions fail.** A beta may carry different rate limits or pricing. *Response:* check both for the specific beta before estimating load or spend.

**Risk 4: a region lacks it.** Betas may not be available in all regions. *Response:* confirm availability for each region we deploy to.

**Risk 5: a platform doesn't accept it.** Not every platform accepts every beta. Where a beta is accepted, its name is identical, so no renaming layer is needed. *Response:* verify acceptance per platform and store each name once.

**Risk 6: names are sent but dropped.** Claude Platform on AWS, Claude Models on Google Cloud (Anthropic managed), Claude Models on Google Cloud (Google managed) and Claude in Microsoft Foundry take beta names in the `anthropic-beta` header, as the Claude API does. The Google managed offering reads only one such header and ignores any others. *Response:* always send several betas to these platforms as a single comma-separated header:

```http
anthropic-beta: feature1,feature2,feature3
```